Kwame is adding types to an untyped reporting service at a nonprofit. The service fetches the organization's Claude token usage and passes the parsed JSON around as a loose dictionary, so he needs to know the outermost shape before he can define it.

The service calls Get Messages Usage Report (`GET /v1/organizations/usage_report/messages`), part of the legacy Usage and Cost API. A successful 200 response is a JSON object with three top-level fields:

- `data` is an array of time buckets, oldest first.
- `has_more` is a boolean that says whether more results exist.
- `next_page` is a cursor string, or `null` when `has_more` is false.

Kwame therefore makes `next_page` nullable in his type and treats `data` as a list rather than a single total. For any new integration, `GET /v1/organizations/analytics/usage` in the Usage and Cost Analytics API is the endpoint to use.